**`limit` and `page` on List Academy Enrollments**

The `limit` and `page` query parameters paginate the Claude API's List Academy Enrollments endpoint, which lists members' progress in Claude Academy courses. `limit` sets the items per page, defaults to 20, and ranges from 1 to 1000. `page` takes the `next_page` token from the previous response; `next_page` is a string or null. Both parameters are optional. The endpoint needs an Admin API key with `read:academy` in a Claude Enterprise organization without HIPAA readiness enabled.

```bash
curl "https://api.anthropic.com/v1/organizations/academy/enrollments?limit=100&page=$NEXT_PAGE" \
    -H 'anthropic-version: 2026-10-21' \
    -H "Authorization: Bearer $ANTHROPIC_API_KEY"
```